**MCP servers for code search in Claude Code**

An MCP server can connect Claude Code to an index of your repository. This applies when your organization already runs a code search or RAG index over the code: expose that index as an MCP tool, and Claude queries it instead of reading files directly. MCP servers are one of the on-demand mechanisms, alongside skills and plugins, for large codebases whose CLAUDE.md files have become hard to govern.